**From a claude.ai/code URL to the right log line**

A session ID starts with `session_` in its claude.ai/code URL, but you swap that prefix for `cse_` to locate the session's review status in a Claude Code self-hosted runner's log (public beta, Team and Enterprise plans). With v2.1.341 or later on both runner and session, an ending of `on` on every match means the session says auto mode's server-side classifier review arrived. Any release may reword the line, which looks like this:

```text
[runner:session] <session-id> auto mode server check, as the session reports it: on
```